**Q: What powers do MCP community mods actually have? Can they ban people?**

They can ban temporarily. In the Model Context Protocol project, SEP-2148 (MCP Contributor Ladder, created 2026-01-15) gives Community Moderators, the role responsible for moderation and Code of Conduct enforcement, four privileges:

- moderation rights on community platforms (Discord, GitHub Discussions)
- access to moderation tools and private moderation channels
- authority to issue warnings, mute users, or temporarily ban users for Code of Conduct violations
- a listing in the community moderator roster

The ban authority is stated as temporary and is tied to Code of Conduct violations. Moderators escalate serious or complex incidents to Core Maintainers.